Several engineers at a game studio share a pool of lore documents that Claude reads when drafting dialogue. Files keep coming and going, and the team's only record is a chat thread where people are supposed to announce changes.

The Activity Feed of the Compliance API can replace that thread. When the organization's Compliance API is on, the feed records three Claude Files API operations made from the Claude Console, a CLI sign-in or a Developer API key:

- Uploads (`POST /v1/files`) appear as `platform_file_uploaded`.
- Content downloads (`GET /v1/files/{file_id}/content`) appear as `platform_file_content_downloaded`.
- Deletions (`DELETE /v1/files/{file_id}`) appear as `platform_file_deleted`.

Listing files and retrieving file metadata are not recorded. Operations that happen while the Compliance API is off are not recorded either, and those records cannot be recovered later. The studio should turn the Compliance API on before relying on the feed, and last month's changes will stay unlogged.